Monthly API credits from Claude Max, Ultra, and Team plans work with any available Claude model on the Claude Platform. The covered uses include the Claude API (both the Messages API and the Message Batches API), the Playground in the Claude Console, Claude Managed Agents, and the Claude Agent SDK.